A middle school science teacher is tired of handouts that list every question at the top and leave students hunting for a place to answer. She wants each hint beside its question and room to write after every prompt.

The `k12-lesson-differentiation` skill (anthropics/k12-teacher-skills) arranges this in `differentiation.json`, the file behind its teacher plan and three tiered worksheets. Each task has its own key in the `shared` content block and is pulled one at a time, so scaffolds sit with their task. This pair renders Task 1 as a numbered item followed by writing room:

```json
{"type": "from_shared", "key": "t1", "label": "1"},
{"type": "workspace", "size": "med"}
```

The skill says to place a `workspace` block after each task and after every other prompt students answer: the exit ticket, Reflect, If you finish early, and a tier-only extension.